**Decision guide: which Claude Code permission mode suits a build-tooling change?**

Tasks such as changing a package manager's configuration or updating git hooks often touch protected paths. These are a small set of paths, holding repository state and Claude's own configuration, for which each Claude Code permission mode has a separate write rule.

**First, does the task touch any of these?**

| Area | Protected names include |
| :- | :- |
| Package managers | `.npmrc`, `.yarnrc`, `.yarnrc.yml`, `.yarn`, `.pnpmfile.cjs`, `bunfig.toml`, `.bunfig.toml`, `.cargo` |
| `.pnp` files | `.pnp.cjs`, `.pnp.js`, `.pnp.loader.mjs`, `.pnp.data.json` |
| Build systems | `.bazelrc`, `.bazelversion`, `.bazeliskrc`, `.mvn`, `gradle-wrapper.properties`, `maven-wrapper.properties` |
| Hooks | `.husky`, `.pre-commit-config.yaml`, `lefthook.yml`, `lefthook.yaml`, `.lefthook.yml`, `.lefthook.yaml` |
| Editors and tools | `.vscode`, `.idea`, `.devcontainer`, `.ripgreprc`, `pyrightconfig.json` |
| Git and Claude | `.git`, `.config/git`, `.claude` (with a few exceptions) |

**Then choose by who should decide on those writes.**

- If you want to approve each one yourself, use `default` or `acceptEdits`, since both prompt. `acceptEdits` lets ordinary file edits run without asking in the meantime.
- If a classifier model should decide, use `auto`, which routes protected-path writes to it.
- If the writes should not happen in a locked-down CI job or script, use `dontAsk`, which denies them. A `dontAsk` job asked to edit `gradle-wrapper.properties` is denied that write.
- If everything should go through, `bypassPermissions` allows the writes. Use it only in isolated environments such as containers, VMs, or dev containers without internet access.